**The entity resolution problem**

Entity resolution is the task of recognizing when different surface forms, the names as written, refer to one real-world entity. In the Claude Cookbook guide "Knowledge graph construction with Claude", extraction runs on each document separately, so one entity can show up under several names. The guide's run with `claude-haiku-5-5` on six Apollo summaries listed both "Buzz Aldrin" and "Edwin Aldrin" as PERSON entities. The stage after extraction resolves such duplicates.